`limits` is the body parameter of the Claude API's Set Workspace Rate Limits endpoint (`POST /v1/organizations/workspaces/{workspace_id}/rate_limits/{rate_limit_id}`). It is an array of `WorkspaceRateLimitUpdateValue` items, with at least 1 and at most 16 entries. Every item has a `type`, naming the rate limiter, and a `value`. The endpoint changes only the limiter types that appear in the array, and any type left out keeps its current value.

```json
{
  "limits": [
    {
      "type": "fast_itpmca",
      "value": 0
    }
  ]
}
```